**The user typed something while my tool was running**

*Hi all! In my app Claude asked for `web_fetch` and my database lookup at once. While the lookup ran, the user added "oh, and keep it short." Can that ride along in the message with my lookup result?*

Hold it back for one step. When a Claude API turn mixes a server tool (executed by Anthropic) with a client tool (executed by your code), the follow-up user message may contain `tool_result` blocks and nothing else. Any block placed after the results, text included, signals to the API that the assistant turn has ended, while the fetch Claude called directly is still unresolved, and the request fails with a 400.

Queue the user's remark, send the results alone, wait for the turn to complete, then send the remark as its own user message.